Dev, a mobile app programmer at a fitness company, wants his team's code checked for vulnerabilities by Anthropic's scanning tool. His company is a Claude Enterprise customer, and he is unsure who has to act before the team can start.

The person to ask is his organization's admin. Claude Security, which scans codebases for vulnerabilities and drafts targeted patches for its findings, has been open in public beta to all Claude Enterprise customers since Anthropic's announcement of April 30, 2026. Admins turn it on in the admin console. Dev's company is eligible because it is a Claude Enterprise customer, and the step that remains belongs to an admin. He sends a short message to the colleague who administers their account, asking her to enable Claude Security in the admin console.